**I created the Claude SAML app in PingOne and clicked Configure. What goes where now?**

Information travels in both directions at this stage. In PingOne, choose "Manually Enter" and supply Claude's service provider (SP) details, which are the ACS URL and the Entity ID. You get both from the WorkOS setup flow, the single sign-on flow in Claude's Identity and access settings. Next, download the PingOne IdP (identity provider) metadata and upload it in the WorkOS setup flow when it prompts you. The SAML step ends in Attribute Mappings, where `email` is mapped to the PingOne Email Address attribute. This procedure holds for Claude Team plans, Enterprise plans, and Console organizations.